# Triage notes: three tickets closed as expected Claude Tag API behavior

These invented tickets concern an internal Python tool built on the Claude Tag API, a beta for Claude Enterprise organizations only.

## Ticket 1: "No paging code, so we must be missing channels"

```python
client = anthropic.Anthropic()

channels = client.beta.organization.claude_tag.slack_channels.list(
    slack_workspace_id="T01ABCD2EFG"
)

for channel in channels:
    print(f"{channel.id}: {channel.slack.channel_id}")
```

**Resolution:** Nothing is missing. In the Python SDK, the loop over `channels` requests additional pages automatically. The workspace is named by Slack's own ID, and each line prints the API's channel ID beside Slack's.

## Ticket 2: "The cursor vanished after we added a channel filter"

The reporter added `slack_channel_id` to the list request and saw no cursor in the response.

**Resolution:** That parameter (`slackChannelId` in Java, `slackChannelID` in PHP, `SlackChannelID` in C# and Go) turns the list into a lookup of one channel. Such a request doesn't page. It disregards the cursor and any valid limit, and its response has no cursor.

## Ticket 3: "Rate-limit headers are intermittent"

Proxy logs showed `anthropic-ratelimit-requests-limit`, `anthropic-ratelimit-requests-remaining` and `anthropic-ratelimit-requests-reset` on some error responses and not on others.

**Resolution:** Their presence depends on how far the request got. Once the API has checked it against the read or change budget, all three appear, whatever the status. The bare responses came from a key with the wrong scope, and a wrong key, scope or header gets a request refused before the check.

The same logs held a few `429 Too Many Requests` responses. These arise from exceeding either budget or, when setting up a channel, from Slack's own limits. The tool now waits the seconds given in `retry-after` before resending.